**Getting a conversation back after remote session cleanup**

A conversation from an SSH or WSL Code session that Claude Desktop on third-party (3P) deleted automatically can return to the device only while Claude Code's transcript survives on the host or in the WSL distribution. Without that transcript, nothing of the conversation remains. The app can't restore the deleted session itself, so the user begins a new session from the transcript and the app copies the conversation over. This route is resuming a saved session, and it works only where that feature is available.